A newly promoted engineering manager hasn't used a meeting recorder before. Her week now holds daily team check-ins and one-on-one talks with each report, and people keep asking her about choices made earlier in the month. She wants to know whether an assistant with access to meetings suits this routine, and where to begin.

The Wispr Flow listing in the Claude marketplace names situations like hers. It mentions "recapping a standup, prepping for a 1:1, or chasing down a decision from three weeks ago," and says that in such cases Wispr Flow gives Claude the context to help. A standup is the short team check-in, and a 1:1 is a one-on-one meeting.

For getting started with Wispr Flow itself, the listing sends users to wisprflow.ai. The listing page also carries the "Add to Claude" link for connecting it.